**Beta header, defined with an example**

A beta header is how a Claude Platform request gains access to something that the standard API does not include yet: an experimental feature or a new model capability. `compact-2026-09-04` is one such header. It is required for background compaction, the beta Messages API feature in which a summary request runs while the conversation continues on its full history. In the Python SDK, a call to `client.beta.messages.create` carries it as `betas=["compact-2026-09-04"]`.